**Claude writes the product blurbs in our online catalog and tags expense transactions in our finance app. Customers see the output of both. Which classification do they get?**

Typical versions of both are non-promptable offerings, and the reason in each case is fixed output. Claude Platform labels an offering built on Claude promptable or non-promptable based on what end customers can do with it.

For product descriptions, end customers browse a catalog, and what they see are descriptions written from your product data. For expense categorization, end customers submit a transaction and get back a category from your list. A customer who submits a taxi receipt, for example, receives one of the categories you defined. Compare your two features with these descriptions, because a version that lets customers do more could be classified differently.